"Claude was able to identify some details that the human eye missed," said Carolina Tavares, describing chargeback handling at the digital bank where she is Lead Product Manager. In that workflow, complex cases carry several verification requirements, and Claude covers translation of documents, analysis of the claim and a recommended decision. The bank is N26, and the quotation appears in Anthropic's customer story about it.